A customer emails a 3D model of a valve block, and the shop's junior estimator asks whether Claude can load it, tidy up a corner and measure it.

Path C1 of the `rfq-to-quote` skill in the Claude for Manufacturing plugin is written to do the loading and measuring. It imports the customer's STEP file as bodies into a new document, named like any estimating model, and the file has to be on the machine running Fusion. It then reads the bounding box, the volume, and the planar and cylindrical faces with their sizes. Tidying the corner is ruled out, because nothing is generated on this path: no sketch, no extrude and no change to the imported bodies. The estimator should also know that path C1 is unverified and has never been run through the connector.